How a workspace rate limit affects the rest of a Claude API organization depends on what the limited workspace actually consumes. Take an organization limit of 2,000,000 input tokens per minute for a model and a workspace limit of 1,500,000. When that workspace runs at its full 1,500,000, the other workspaces have 500,000. At 1,000,000 of use they have 1,000,000, and at 0 they have all 2,000,000.